The clinical-note-extract skill in Anthropic's anthropics/healthcare repository projects its three assertion axes (`presence`, `temporality`, `experiencer`) deterministically onto the flat 6-class label of the i2b2/n2c2 2010 assertion task, for benchmark scoring. The conditions are checked in order, starting with the experiencer, then hypothetical temporality, then presence:

```
if experiencer != patient        → associated_with_someone_else
elif temporality == hypothetical → hypothetical
elif presence == absent          → absent
elif presence == possible        → possible
else                             → present
```